**`/model` and the prompt cache**

Running `/model` in Claude Code to move off a family that has hit its Opus or Sonnet limit has a side effect on caching. Each model keeps its own prompt cache, so the model you switch to has none of the conversation cached. The next request therefore re-reads the whole conversation with no cache hits.